**Storing a staging key and a production key under one variable name**

You might want two different secrets, one for staging and one for production, both exposed as `NOTION_API_KEY`. A single Claude Managed Agents (beta) vault (a credential store) will not hold both as active credentials. The variable name is the credential's `secret_name`, and no two active credentials in a vault may share it. MCP credentials follow the same rule with `mcp_server_url`. The second request fails with a 409. Uniqueness is checked per vault, and archiving the existing credential releases its key.